An in-house attorney who handles dozens of matters notices that the options at the end of one subpoena analysis read differently from those on the last one, and he wonders whether there is a fixed menu behind them. There is a default set. The subpoena-triage skill in the litigation-legal plugin of Anthropic's claude-for-legal repository closes with a next-steps decision tree, a list of options from which the lawyer chooses. It has five default branches:

1. draft the X
2. escalate
3. get more facts
4. watch and wait
5. something else

The skill calls these branches "a starting point, not a lock-in." It instructs Claude to customize them to what the triage just produced, which is why the wording can change from one subpoena to the next. The attorney still picks the branch himself.